**Claude Tag quoted "request blocked: this credential has restrict_credential_minting set, so Google's credential-minting endpoints are refused". Is that Google IAM denying us, and do I have to fix it?**

The refusal comes from a Claude Tag setting on the connection. Your Google Cloud identity was connected through **Federated agent access** with **Block requests that mint new credentials** selected, and Claude sent a request that the block refuses, such as one that creates keys, tokens, or other credentials. The request gets HTTP 403 with that reason.

If Claude doesn't need the request, you don't have to change anything. Look at a fix only when Claude does need the call, and keep in mind that the block is a safeguard on top of IAM and doesn't replace it.